A person working with only a keyboard in Claude Desktop for Claude for Government can get a design or slide deck made and revised by asking Claude to create it and change it. Editing it directly or exporting it is different, since those actions call for a mouse or some other pointing device. This limit applies to Design and Slides, a beta feature that administrators must enable and that needs Claude Desktop 6.6395.0 or newer.